Which numbers should a test print? The developer of a museum audio-guide writer sends the same Claude API request twice and prints one summed token total per call. The totals tell him nothing about whether prompt caching is doing anything.

A cache probe, the scratch script that repeats one byte-identical request, reports four usage meters separately:

- `input_tokens`: regular input
- `cache_creation_input_tokens`: input written to the cache
- `cache_read_input_tokens`: input read from the cache
- `output_tokens`: what the model generated

All four are printed for the first request and again for the second, eight values in total. A summed figure hides the split between regular input, cache writes and cache reads, and that split is what shows whether the exhibit descriptions were reused. The probe fails when the second request's `cache_read_input_tokens` is zero.